**Q: My MCP client calls `tools/list` at startup and flags certain requests with `task`. Is that still the way to get tasks?**

That was the experimental `2025-11-25` approach. SEP-2663, the Model Context Protocol (MCP) Tasks Extension proposal created on 2026-04-27, lets servers return tasks unsolicited, meaning in response to ordinary requests that carry no `task` flag. A task here is an asynchronous handle that the client polls for a result. The change eliminates both the per-request opt-in and the `tools/list` warmup call. The extension capability, `io.modelcontextprotocol/tasks`, becomes the single handshake point: the client includes it in its per-request capabilities and the server decides whether to create a task. Because SEP-2663 is a Final historical record, confirm the behavior in the current MCP specification.